`BetaManagedAgentsSessionThreadAgent` is the resolved `agent` definition for a single `session_thread` in the beta Sessions API for Claude Managed Agents. It is a snapshot of the agent at thread creation time. The multiagent roster is not repeated on this object; a client that needs the roster reads it from `Session.agent` instead.